**`CLAUDE_CODE_FILE_READ_MAX_OUTPUT_TOKENS`**

The environment variable `CLAUDE_CODE_FILE_READ_MAX_OUTPUT_TOKENS` overrides the default file read token limit in Claude Code. It was added in version 2.1.0, which was released on January 7, 2026. The limit it replaces is measured in tokens and applies to file reads. The installed version can be checked with `claude --version`.

```
CLAUDE_CODE_FILE_READ_MAX_OUTPUT_TOKENS
```